Copying settings from an older project, the developer of a theater stage-management agent has collected a pile of experimental request headers. She now wants the server to remember the running cue-sheet conversation between turns, and she can't tell which headers that takes.

The feature is message threads on the Claude Messages API, and it requires exactly one beta header:

```
message-threads-2026-08-12
```

Beta headers give access to experimental features and new model capabilities before they become part of the standard API. Message threads are in beta on every model, so this header accompanies her `/v1/messages` requests along with the `thread` parameter.

Another header in her pile, `compact-2026-09-04`, belongs to compaction on demand. It can still be sent on a thread, but threads don't need it, and a request with `thread` that sets the `compaction` parameter returns a 400 error.